**What a skill about Zoom integrations should contain**

Developers reading a Zoom skill should find code that is real and works, an account of common mistakes and limitations (called gotchas), and links to official sources. Where a contributor has a choice of source to link, Zoom documentation is the preferred one. These expectations are written into the skill format guidelines of the partner-built Zoom plugin, a Claude plugin for planning, building and debugging Zoom integrations that is kept in anthropics/knowledge-work-plugins.